**Q: I've always pinned dated model IDs in production. `claude-opus-5-6` has no date, so it's an alias that could change under me, right? Where's the dated version?**

That reasoning applies to older models only. Every Claude model ID is a pinned snapshot, and this includes the dateless IDs used from the 4.6 generation on. `claude-opus-5-6` is itself the snapshot for Claude Opus 5.6, so you are already pinned when you use it.

The pattern you remember belongs to models before the 4.6 generation. For those, the Claude API alias is a convenience pointer that resolves to a dated ID. For newer models such as Claude Opus 5.6 or Claude Sonnet 5.6, the listed alias simply repeats the ID.